**A previously imported Code session didn't make the move**

A Code session can be absent on the new device even though the final screen of the export never mentioned it. In Claude Desktop on third-party (3P), this happens when the session reached the old device through the import wizard or the automatic copy, the user never sent a message in it after that, and the exporting app was older than 7.37095.0. A new export, with a date range that includes the session, brings it over once imported. The old device must first run 7.37095.0 or later.